A user profile ID goes on each request when a platform offers Enterprise Frontier Safeguards (EFS) to its customers, a beta capability. It refers to a user profile, which is an API record standing for one customer or application. The ID is there because a single workspace with EFS on can carry requests from many customers. With it, Anthropic can tell that customer's or application's requests apart from the platform's own requests and from those of other customers.